**Q: I'm an Owner in our Claude Enterprise org. Can I apply the unified HIPAA configuration as a trial and roll it back if people complain?**

Neither part works. Only the Primary Owner can apply the unified HIPAA configuration, the organization setting that lets your Business Associate Agreement (BAA) with Anthropic cover chat, Claude Code, Cowork (local mode), and several cloud features together. Owners can help prepare, but they can't apply it.

There is also no rollback. The configuration applies to your whole organization and can't be undone. Some settings turn off, and your earlier settings aren't restored automatically.

If the **Apply** button is grayed out and says to contact Anthropic Support, your organization can't apply the configuration on its own.